Attestation rules are the five sample SIEM (security information and event management) queries that Anthropic offers for Security posture on Claude Platform. One covers accepted risks, one covers controls attested as Failed, one covers unexpected editors, one covers bursts of changes by a single person, and one covers attestations that end automatically. All five read the same Compliance API Activity Feed activity type, so every query opens with this line:

```sql
type == "org_security_control_attestation_updated"
```